**Am I correct that the Claude Team plan handles administration and billing in one place for the whole team?**

That is correct. The Claude Team plan provides centralized admin controls and centralized billing, which Anthropic said in its January 28, 2026 update "make it easy to manage your team." Pricing on the plan is set by seat, with standard and premium seat types, each available at a monthly-billed rate or at a lower rate with an annual discount as of that date. One specific action open to admins is purchasing additional capacity for the team when power users need more usage than their seats include.